**Total beginner here. In the Console I subscribed my Claude Managed Agents webhook endpoint to `session.status_idled`, but the JSON that arrives starts with `"type": "event"`. Did I set up the subscription incorrectly?**

That line is expected and is no sign of a bad subscription. The body has two fields called `type`. The outer one is `"event"` and only labels the envelope. Look inside the `data` object for the second one, `data.type`, which names what happened, such as `"session.status_idled"`. Subscriptions are made per `data.type`, and your handler should branch on it too. With the Python SDK, where `event` comes from `client.beta.webhooks.unwrap()`:

```python
data = event.data
match data.type:
    case "session.status_idled":
        session = client.beta.sessions.retrieve(data.session_id)
```